Claude Managed Agents (beta) supports twenty models, grouped here by family:

- Fable: `claude-fable-5-2`, `claude-fable-5-1`, `claude-fable-5`
- Mythos: `claude-mythos-5-2`, `claude-mythos-5-1`, `claude-mythos-5`, `claude-mythos-preview`
- Opus: `claude-opus-5-6`, `claude-opus-5-5`, `claude-opus-5`, `claude-opus-4-8`, `claude-opus-4-7`, `claude-opus-4-6`, `claude-opus-4-5-20251101`
- Sonnet: `claude-sonnet-5-6`, `claude-sonnet-5-5`, `claude-sonnet-5`, `claude-sonnet-4-6`
- Haiku: `claude-haiku-5-5`, `claude-haiku-4-5-20251001`

Two of these IDs, one Opus and one Haiku, end in a date suffix.